**How to set up Sign in with Google for Claude Desktop on 3P**

These steps use the Vertex connection keys of Claude Desktop on 3P to let users sign in with Google instead of relying on a credentials file.

1. **Enter the client ID.** Put a Desktop-app OAuth client ID in `inferenceVertexOAuthClientId` (string, since 1.2581.0). A value from an MDM profile, the local configuration file or the Enterprise Admin Console applies without approval. One delivered by a bootstrap server waits for the user's consent, unless machine-scoped device management set the server's address or `trustBootstrapDelivery` overrides the default.
2. **Add that client's secret.** It belongs in `inferenceVertexOAuthClientSecret` ("Google OAuth client secret", string, since 1.2581.0). Google does not regard such secrets as confidential, which is why the Admin Console can set this key.
3. **Decide whether to change scopes.** With `inferenceVertexOAuthScopes` ("Google OAuth scopes", string, since 1.2581.0) unset, the default uses claude.api, or cloud-platform on Vertex AI. To override it, supply a space-separated list.
4. **Optionally pre-fill the account.** From 1.12603.0, `inferenceVertexOAuthLoginHint` fills in Google's account chooser and forwards to your federated identity provider. The token `{username}` expands to the OS login name, so a value such as `{username}@example.com` differs for each user.
5. **Plan for Code sessions over SSH.** With Claude Models on Google Cloud and its default scopes, those sessions use this same sign-in. On Vertex AI, or when the scopes are wider, the token stays on the local computer. Every user then runs this command on each Linux or macOS host:

```bash
gcloud auth application-default login --no-launch-browser
```